Now and then, a crossword-construction tool gets no grid back at all. The failures cluster on the toughest puzzles, for which the developer set Claude Sonnet 5.6 to work at its highest level.

On Claude Sonnet 5.6, thinking counts toward `max_tokens`, and the model can hit that limit before it writes any answer. This is most likely at `max` effort, the top value of `output_config.effort` in the Messages API. Adaptive thinking is always on for this model, so switching it off is not a way out.

Two fixes exist. Lowering effort reduces how much the model thinks; `high` and `xhigh` are worth trying before `max`, which can use many more tokens for no gain. Raising `max_tokens` gives more room, up to a ceiling of 128,000 tokens. With a large limit, the response should be streamed.